The floor view in Claude for Manufacturing's daily-production-report skill matches machines drawn on a floor plan to assets in the plant's data, and it accounts for mismatches in both directions. A drawn machine that matches no asset is listed under the schematic, and so is an asset that has no machine on the drawing. Neither kind is dropped. The lists are headed *On the plan, not in the data* and *Not on the floor plan* respectively.